Astronomy club members use a Ruby chatbot to check conditions before a night of observing. A site is always needed for the lookup. The temperature scale is a nicety that members may skip, but when given it should be one of two words.

With the Ruby SDK's tool runner (beta), which executes tools on Claude's request, these rules live in an input class derived from `Anthropic::BaseModel`. A field declared with `required` is mandatory, and one declared with `optional` may be left out. Both take a symbol for the name, a type such as `String` or `Integer`, and a `doc:` string describing the field. To restrict a field to a closed list, give it the type `Anthropic::InputSchema::EnumOf[...]`.

```ruby
class SkyConditionsInput < Anthropic::BaseModel
  required :location, String, doc: "Observing site"
  optional :unit, Anthropic::InputSchema::EnumOf["celsius", "fahrenheit"],
           doc: "Temperature unit"
end
```